**Q: Our team uses Claude Code, but a partner team runs a different agent framework. Is the Zoom Plugin only useful inside Claude Code?**

No. The `AGENTS.md` file of the Zoom Plugin (partner-built/zoom-plugin in anthropics/knowledge-work-plugins) gives usage notes for both situations. For Claude Code, it says to install or load the directory as a plugin. For other agent ecosystems, it says to treat the `skills/` tree as the primary reusable asset. Your team would load the plugin, whose manifest is `.claude-plugin/plugin.json`, and your partner team would draw on `skills/`, which contains all the plugin's skills and their supporting references. `AGENTS.md` itself is a cross-platform discovery file for agent tools that look for that filename.